Is approval handling needed only for tools set to `always_ask`? In Claude Managed Agents (beta) it is not. A second policy also produces paused calls: whenever it has no determination for a call, the tool event arrives with `evaluated_permission` equal to `"ask"`, and the call stays paused until the client decides. Keep the `event.evaluated_permission === "ask"` check in your TypeScript event loop, and do not approve every call blindly, for agents that use `permission_policy: { type: "auto" }`.